**We've been calling `/v1/organizations/tunnels` through the Admin API for a while. A colleague mentioned there's a newer API, but as I understand it the old endpoints still work for now. Have I got that right?**

Yes, you have. Anthropic's Tunnels API supersedes the Admin API endpoints at `/v1/organizations/tunnels`, and those older endpoints remain available during a migration window. Your existing calls can keep running in that window while you move over. The replacement uses paths under `/v1/tunnels`, such as `/v1/tunnels/{tunnel_id}/certificates` for a tunnel's certificates. Keep two conditions in mind as you migrate: the Tunnels API requires the `anthropic-beta: mcp-tunnels-2026-06-22` header, and because it is in research preview, it may change without a deprecation period.